**My deal has several layers of debt. I believe spare cash should pay them down in priority order and that no balance should ever dip below zero. Does the lbo-model skill agree?**

Yes on both points. Anthropic's lbo-model skill notes that when a leveraged buyout (LBO) has multiple debt tranches, the separate layers of borrowing, there is usually a priority order among them. A cash sweep, the use of available cash to pay down debt, should respect that priority waterfall. The skill also states that balances cannot go negative, and it tells Claude to use MAX or MIN functions appropriately to enforce this. Debt paydown and cash sweeps are listed among the skill's common problem areas for LBO models.